**Which proxies the Claude apps gateway says to trust**

A proxy that adds the connecting address to `X-Forwarded-For` on its own is the only kind that belongs in the Claude apps gateway's list of trusted proxies. Gateway operators began seeing this advice in the log on November 4, 2026, when Claude Code 2.1.318 revised the hints. The configuration key those hints refer to is `listen.trusted_proxies`.